A cinema chain's developer starts designing a translation table between identifiers in activity events and identifiers in the plugin inventory, assuming that two systems mean two ID schemes.

The table is unnecessary. Plugin, version, and marketplace IDs in Compliance API Activity Feed events are the same IDs that the Plugins API returns to a Claude Enterprise organization. A plugin ID such as `plugin_01Hq3vX8kZcN2mB7pR4tY9wL` in an event can be used directly.

The join must tolerate misses, though. An event can name a marketplace that `GET /v1/organizations/plugin_marketplaces` does not list, such as a marketplace of plugins that Anthropic publishes. Keep those events and display the raw ID. Two events also need special care: `plugin_installation_preference_updated` uses `name` and `marketplace_id` instead of the plugin's `id`, and `plugin_version` in `claude_plugin_security_scan_completed` is not a version ID.